A warehouse assistant written in TypeScript crashes whenever its quick stock lookup throws an error, ending the conversation while a slow inventory audit is still running. The developer started from the TypeScript program in the docs tutorial "Build an async tool loop" and added her own tools. Async tools on the Messages API let slow calls return a `"running"` result first and their outcome later.

The tutorial's programs leave error handling for your own tools to you. When a quick tool fails, catch the error and answer that call with a `failed` result. Do the same when a slow tool can't start, for instance if launching the audit throws. In both cases the call gets its answer and the error doesn't end the loop. Anthropic's reference Python loop handles these failures this way.